Somewhere in the agent definition there must be a switch for reasoning, assumes a developer building a property-inspection agent on Managed Agents. The agent has to weigh photo notes, repair estimates and past reports, and she wants to be sure Claude works through them before it writes a summary. She searches the definition and finds nothing to set.

Nothing is missing. Thinking, the feature that lets Claude reason through a problem ahead of its answer, is always on in Managed Agents. The product chooses the thinking configuration itself, so an agent definition contains no `thinking` field to fill in.

The `thinking` parameter she remembers belongs to the Messages API. There a request can set it, for example to `{"type": "adaptive"}`, or to `{"type": "disabled"}` on models that accept that value. Neither setting carries over to her inspection agent.